A freelance translator keeps a simple list of every add-on she installs, with a note on what each one contains and which outside address it talks to. She is about to add a file converter to Claude and needs to fill in her entry.

For the Convertfile plugin, the "What's included" part of its Claude marketplace listing names two components. One is called Convertfile, and it connects to `mcp.convertfile.io`. The other is `convertfile-conversions`, which converts a picture, a sound or a text file and answers questions about file formats and conversions.

Her entry can therefore take two lines:

```
Convertfile: connects to mcp.convertfile.io
convertfile-conversions: converts files, answers format questions
```

Those two items are everything the listing shows as included, and `mcp.convertfile.io` is the only connection address it gives.